Overnight, a patent-abstract digest service fills its logs with one repeating failure for a single research lab. The retry queue keeps resubmitting the lab's Claude requests, and each is refused with `user_profile_billing_not_authorized`.

The Claude API returns that error once a Claude Platform OAuth (beta) connection, the link that lets an app bill a customer's Claude organization, has ended. From then on, requests that bill that customer are refused and the connection's tokens stop working, so resubmitting the jobs doesn't help. The service should pause the lab's jobs, mark the account as unlinked, and ask the lab to link again if it wants to continue.

One exception affects older customers. An access token from a connection approved with the deprecated `org:billing_attribution` scope might work until it expires, so a token that still works isn't proof that such a connection is active.